# Preflight Checklist Before a First Claude Managed Agents Request

Run through these items before calling Claude Managed Agents, the beta service in which Anthropic provides the agent loop, tool execution and runtime for Claude.

- [ ] **Skip the application.** Cloud sandboxes (managed by Anthropic) and self-hosted sandboxes (on your own infrastructure) are both usable without applying to join the beta.

- [ ] **Check the organization's HIPAA readiness setting.** Either sandbox type requires an organization that does not have HIPAA readiness enabled.

- [ ] **Pick a platform.** The choices are the Claude API, Amazon Bedrock, Claude Platform on AWS, and Claude Models on Google Cloud (Anthropic managed). Some features and session behavior on the three cloud platforms differ from the Claude API.

- [ ] **Expect beta status everywhere.** It applies on every model and on each of those four platforms.

- [ ] **Obtain credentials.** They can be for the Claude API or for a cloud platform that offers Managed Agents.

- [ ] **Cover every request with a beta header.** Each call to a Managed Agents endpoint needs one. Raw HTTP requests send this line, while the SDK and the `ant` CLI add it themselves:

```http
anthropic-beta: managed-agents-2026-04-01
```

- [ ] **Look for feature-specific header rules.** If the documentation page of the feature you are calling says something else about headers, follow that page instead of the default above.